A freelance consultant has promised a client a demo of software that listens to a call and writes up what was said. He would rather study an existing project than begin with an empty folder. Live call media comes from Zoom Realtime Media Streams (RTMS), and the `zoom-rtms` skill in the partner-built Zoom plugin lists three AI integration samples under github.com/zoom:

- `rtms-meeting-assistant-starter-kit` is an AI meeting assistant with summaries.
- `arlo-meeting-assistant` is a production meeting assistant with a database.
- `videosdk-rtms-transcribe-audio` does Whisper transcription.

Since his demo centers on written summaries, `rtms-meeting-assistant-starter-kit` matches it most closely. If the client later asks for a production system with a database, `arlo-meeting-assistant` is the sample described that way. Should the job shrink to turning speech into text with Whisper, he can read `videosdk-rtms-transcribe-audio`.